Amara, who supports a payments integration, has a long upgrade guide, full endpoint documentation and a troubleshooting log. She wants Claude Code to be able to consult them without reading everything on each use of her plugin skill. The skill-development skill in Anthropic's plugin-dev plugin assigns such material to the skill's references/ directory, which is loaded as needed. It lists what to move there:

- Detailed patterns and advanced techniques
- Comprehensive API documentation
- Migration guides
- Edge cases and troubleshooting
- Extensive examples and walkthroughs

Each reference file can be large, at 2,000-5,000+ words. This contrasts with SKILL.md, the main file, which is always loaded when the skill triggers and should stay under 3,000 words. Amara can place her upgrade guide in `references/migration.md` and her endpoint documentation in `references/api-reference.md`, then point to both from SKILL.md.